# How to pull the first four report tables in the initiating-coverage skill

The initiating-coverage skill belongs to the equity-research plugin in Anthropic's `anthropics/financial-services` GitHub repository. Its Task 5, Report Assembly, builds the final Word report. In Step 2 of that task, Claude is told to use its XLSX skill to read the workbook `[Company]_Financial_Model_[Date].xlsx` and produce all 12-20 report tables with proper formatting. Five tables are named and 7-15 more are additional. The first four come from two tabs. In the year labels below, A marks a historical year and E a projected one.

1. **Open the `Income Statement` tab for Table 1, Page 1 Summary Financials.** Take the rows for Revenue, Gross Profit, EBITDA, Net Income, EPS (earnings per share) and FCF (free cash flow). Take the years 2022A, 2023A, 2024A, 2025E, 2026E and 2027E, and build a summary with growth rates and margins.
2. **Read the whole of that tab for Table 2, the full income statement.** Extract all 40-50 line items across 2020A-2024A and 2025E-2029E, keeping every margin and growth rate.
3. **Switch to the `Revenue Model` tab for Table 3, Revenue by Product.** The product block typically starts around row 5. Extract 20-30 rows that show each product category.
4. **Move down the same tab for Table 4, Revenue by Geography.** The geography block typically starts around row 40. Extract 15-20 rows that show each region.

Tables 3 and 4 share a column layout: the product name or region, historical years, projected years, % of Total and YoY (year-over-year) Growth. The starting rows are typical positions, not fixed addresses.